`MessageParam` is a union type in the Claude Messages API, the API where `POST /v1/messages` takes a structured list of input messages and the model generates the next one. A `MessageParam` value takes one of three forms: `UserMessageParam`, `AssistantMessageParam` or `SystemMessageParam`.

```
MessageParam = UserMessageParam or AssistantMessageParam or SystemMessageParam
```